**Q: With Claude Managed Agents in Java, I send my message to the session and then open the event stream, but the early events are missing. Doesn't the stream replay everything from the start?**

It doesn't. A session's SSE (server-sent events) stream delivers only events that occur after it opens, so anything emitted between your send and your connect won't arrive on it. Reverse the order: open the stream, then send the user message. This pattern is called "stream-first". With the Java SDK's beta API:

```java
import com.anthropic.models.beta.sessions.events.BetaManagedAgentsUserMessageEventParams;
import com.anthropic.models.beta.sessions.events.EventSendParams;

try (var stream = client.beta().sessions().events().streamStreaming(session.id())) {
    client.beta().sessions().events().send(session.id(), EventSendParams.builder()
        .addEvent(BetaManagedAgentsUserMessageEventParams.builder()
            .addTextContent("Summarize the repo README")
            .build())
        .build());

    for (var event : stream) {
        // handle each event
    }
}
```

Iterating the stream directly, as this loop does, needs Java SDK 3.3.0+.